**Q: I've been an analyst for years, and I heard Anthropic's investment firm guide has Claude forming the investment thesis for research teams. Is that what it proposes?**

No. In Anthropic's guide "The AI investment firm", the thesis stays with people. For research and diligence, a front-office seat, the guide lists three things that the team keeps: the thesis, conviction and management access. What it assigns to Claude is the routine side of the job, namely reading filings, making model updates and writing first drafts of notes. This follows the guide's general division, in which Claude can take on routine work while people focus on decisions and work that requires judgment.